# Worked example: fetching an eligibility list file on Google Cloud (Anthropic managed)

An engineer reaches Claude through Google Cloud, Anthropic managed, and needs the file for one version of an eligibility list. Her platform has Anthropic's approval for this, which the beta Download Eligibility List endpoint requires of every caller.

**1. Set the ID.** The `eligibility_list_id` path parameter is a string that names the version to download, so she puts the version's `elst_...` ID in `ELIGIBILITY_LIST_ID`.

**2. Send the request.** Her project goes into the URL, and `gcloud` prints the access token used as the bearer credential:

```bash
curl https://claude.googleapis.com/v1/projects/$ANTHROPIC_GOOGLE_CLOUD_PROJECT/locations/global/claudeOrganization/invoke/v1/user_profiles/eligibility_lists/$ELIGIBILITY_LIST_ID/content \
    -H 'anthropic-version: 2026-10-21' \
    -H 'anthropic-beta: platform-efs-attestation-2026-11-05' \
    -H "Authorization: Bearer $(gcloud auth application-default print-access-token)"
```

**3. Handle a 404.** The first attempt fails with HTTP 404 and the code `eligibility_list_not_found`. That code means no eligibility list version readable by her organization has this ID. She finds that she dropped the last character when pasting, corrects the variable, and reruns the command, this time saving the output as `list_file`.

**4. Verify the copy.** Two standard shell tools give the numbers to compare:

```bash
wc -c < list_file
sha256sum list_file
```

The byte count must equal the version's `file.size_bytes`, and the hash must equal its `file.sha256`. Had either value been different, the right response would have been another download. Both match, so she keeps the file.